When a Claude Enterprise organization wants to assign cost codes to projects and collect tagged spend from its own systems, the Primary Owner first creates an API key under Organization settings > Organization > API. Setting a project's tags then goes through the Admin API, while pulling spend by tag goes through the usage and cost reports of the Analytics API. Integrations should allow for changing paths and names, since both are still in beta.